Scrolling through months of team chat, a social media intern can't separate passing opinions about the company's tone from what was actually signed off. Pinned messages are the shortcut that Tribe AI's Brand Voice plugin for Claude Cowork recommends for Slack. The search strategies of its discover-brand skill include checking the pinned messages in two channels, #brand and #marketing. The stated reason is that "Pinned items often contain approved brand resources or decisions." The accompanying tips say that teams often pin brand guidelines and decisions, and that #brand and #marketing should be searched first because they are the most likely to contain brand discussions. In the plugin's triage of materials, Slack ranks in the CONVERSATIONAL tier.